Adding an MCP server in Claude Code without naming a scope puts it in the `local` scope, which is the default. Two other destinations are available to write to, `user` and `project`, while `managed` is refused with an error because its servers come only from managed settings. You select among the writable three with the `--scope` option of `claude mcp add` or `claude mcp add-json`, as in `--scope project`.